**`webhook-id` and receiver checks in MCP webhook delivery**

In SEP-3415 (MCP Events Extension, created 2026-10-05), `webhook-id` identifies the delivered message, not the upstream event. When the MCP server retries a delivery, it keeps the same `webhook-id` and generates a new `webhook-timestamp` and `webhook-signature`. A receiver SHOULD therefore deduplicate on `webhook-id`. Two more rules apply to each POST: the receiver MUST verify the signature before it processes anything, and it SHOULD reject a delivery whose `webhook-timestamp` is more than 5 minutes old.